triage-nda, the NDA pre-screening skill in Anthropic's Legal plugin (anthropics/knowledge-work-plugins on GitHub), begins its workflow by accepting the non-disclosure agreement in any of three forms. One is a file upload, which can be a PDF, a DOCX or another document format. Another is a URL linking to the NDA in a document system. The third is NDA text pasted directly. When none of these is provided, the skill tells Claude to prompt the user to supply the agreement.